Terraform is installed and the afternoon is free, so a developer at a climbing-gym membership service wants to jump straight to making the Google Cloud bucket that will hold Claude safety data. She owns the project and expects no obstacles.

For customer-owned storage in Enterprise Frontier Safeguards (beta) on Claude Platform, which keeps a workspace's Sealed Safety Data in her own Google Cloud Storage bucket, creating the bucket comes second. Part 1 is checking the Google Cloud organization policies. Part 2 is creating and testing the bucket, and part 3 is using it in a workspace.

If part 1 calls for a policy change, whoever makes it needs `roles/orgpolicy.policyAdmin` on the Google Cloud organization. Project Owner doesn't include that role, so she finds out who holds it, or requests it, before she begins.